# Decision guide: who can my offering serve with Enterprise Frontier Safeguards?

This guide is for teams that offer Enterprise Frontier Safeguards (EFS) to their own customers ("end customers") through a product built on Claude Platform. Start by classifying the offering, since the EFS requirements differ by class. The class also decides your eligible audience and the number of user profiles you need.

**Two questions settle the class.** Can an end customer tell Claude what to do in their own words? Can they get back whatever they ask for? Two yes answers mean the offering is promptable. A no to one or both means it is non-promptable, provided that your product enforces that no.

**If the offering is promptable,** every end customer must be eligible for EFS at the point you first serve them with it. Those who aren't eligible can still be served with standard data retention and human review.

**If the offering is non-promptable and you offer EFS on Claude Platform,** you can serve all of its end customers. Eligibility is required only of those who store their own safety data and review their own Safety Cases.

**If the offering is non-promptable and you offer EFS on a cloud platform,** including Claude Platform on AWS, begin with the EFS requirements for each kind of offering rather than assuming that the Claude Platform rule carries over.

**If your product uses Claude in several ways,** run the two questions on each offering separately. A fixed recap can be non-promptable while an open chat beside it is promptable.

**If you can't tell,** contact your Anthropic account team before launch and treat the offering as promptable until they answer.